**MCP credential versus environment variable credential: how is each kept from the sandbox?**

*The vault lets me store both kinds. Are they protected the same way, or is there a difference I should know before choosing?*

Both stay outside the sandbox in Claude Managed Agents (beta), by different means.

An MCP credential never enters the sandbox at all. What limits it is the URL of the MCP server it is for.

An environment variable credential has a stand-in inside the sandbox. Code that reads the variable sees a placeholder, not the real secret. Its limits are the hosts the credential allows, its injection location, and the environment's allowed hosts.

Neither arrangement changes what the key is permitted to do, so narrow its permissions at the service that issued it.